**The arc of a membership in the Claude Admin API**

A person's time in a Claude Console organization passes through three stages that the Admin API can automate: being invited, being placed in workspaces, and being removed. The Python SDK groups the calls for all three under `client.organization`.

Invitation comes first. `client.organization.invites.create` takes an email address and an organization role. `invites.list` shows pending, accepted and expired invites, and `invites.delete("invite_...")` deletes one and returns an object carrying its `id`. Inviting a member counts as a sensitive action, for which a Console organization by default accepts only an access token with the `org:admin` scope.

Placement is a separate call. `workspaces.members.add` takes the workspace ID first, then `user_id` and `workspace_role`, and it returns a member with those two fields.

Removal exists at two levels. One call takes the person out of a single workspace and returns `user_id`; the other takes them out of the organization and returns `id`.

```python
import anthropic

client = anthropic.Anthropic()
user = "user_01WxYzAbCdEfGhJkMnPqRsTu"
workspace = "wrkspc_01JwQvzr7rXLA5AGx3HKfFUJ"

client.organization.invites.create(email="user@example.com", role="developer")

# Later, for a member with a user ID
client.organization.workspaces.members.add(
    workspace, user_id=user, workspace_role="workspace_developer"
)

# Leaving one workspace
print(client.organization.workspaces.members.remove(user, workspace_id=workspace).user_id)

# Leaving the organization
print(client.organization.users.remove(user).id)
```

Each call in this code invites, adds or removes someone, so in a Claude Console organization each one sends an access token from `ANTHROPIC_AUTH_TOKEN`. `ANTHROPIC_API_KEY` has to be unset, because the SDK and the `ant` CLI send the API key whenever both variables hold values.

Claude Enterprise organizations take a different route. They invite people and add, change or remove members with the User management samples, not with these Console examples.